Claude Haiku 5.5 offers a context window of 1M tokens and can return as many as 128k output tokens. Both limits are larger than on Claude Haiku 4.5, whose context window is 200k tokens and whose output limit is 64k tokens. Using the extra room has a cost implication on the Claude API: long prompts sent to Claude Haiku 5.5 are billed at higher prices, under long context pricing.